**Timeline: agent skills from the design of skills.sh to Andrew Qu's forecast**

Andrew Qu is Chief of Software at Vercel and the builder of skills.sh, a registry for discovering and installing agent skills on top of Anthropic's open Skills spec. A skill carries knowledge or a process that an AI agent can use. His interview with Anthropic covered what he intended at the start, what was under way, and what he expected.

**From day one of skills.sh.** Qu said he always imagined skills as a kind of mutable knowledge, something that changes after it is downloaded.

**As LLMs start writing skills.** Anthropic asked whether LLMs that author and improve skills themselves alter the purpose of such a registry. "I don't think so," Qu answered, explaining that this fits the original design of skills.sh.

**Inside Vercel at the time of the interview.** The company was building whole agents out of skills, though Qu said it still felt new. A lot of the work was skill-based, and the agents were becoming more markdown- and resource-heavy.

**Being released.** Vercel was releasing eve, a framework for building agents. It drew on what the company had learned by building agents and shipping them itself, and skills were among its core pieces.

**Still ahead, in Qu's view.** He did not think that building agents from skills was yet a big practice across the industry. He predicted that it would become one.